**Q: New admin here. When I mark a control Completed in Security posture, is my name tied to it? What else gets written down?**

Your account is stored with it, yes. An attestation on the Security posture page in claude.ai has stored fields, and besides the value you chose (Completed, Accepted risk, or Failed) they include:

* The control you attested to
* When you made the attestation, plus any end date
* Your account, as the person who attested

For an automatic or information-only control, the fields in some cases also hold a copy of the control's current value, taken at the moment you attested. If the page asks you a question, your written answer is saved as the attestation's comment, which is the other stored part.